**Environment lifecycle in the compliance feed: which event types, and what key ties them together?**

The Compliance API endpoint `GET /v1/compliance/activities` returns these lifecycle activities, among others:

- `environment_created`: an environment was created.
- `environment_updated`: an environment was updated.
- `environment_archived`: an environment was archived.
- `environment_deleted`: an environment was deleted.

The shared key is `environment_id`, a string holding the tagged ID of the environment concerned. All four types carry it, so grouping records by `environment_id` gives you one environment's history. Each record also includes an `actor` and an optional `created_at`. Use the `activity_types[]` query parameter to request only these types, and note that it cannot be combined with `exclude_activity_types[]`.